Bringing a new entity into TRES Finance end to end takes seven stages in sequence. Wallets are uploaded first, then a data collection commit runs, followed by balance validation, reconciliation gaps, cost basis through `tres-cost-basis`, the export and import of counterparty contacts, and rollup rules last. The TRES Finance plugin for Claude Code chains these stages in its `tres-onboarding` skill, which should be used only on an explicit user request for full onboarding.